Which Claude API tier gives Claude Fable 5.2 and the Fable 5.1/Fable 5 group 1,500,000 input tokens, 300,000 output tokens, and 10,000 requests per minute each? It is the same tier that sets 5,000,000 input and 1,000,000 output tokens per minute for the Opus, Sonnet, and Haiku groups, with 10,000 requests for Opus 5.6/5.5, Sonnet 5.6/5.5, and Haiku 5.5, and 5,000 requests for Opus 5, Opus 4.x, Sonnet 5, Sonnet 4.6, and Haiku 4.5. That tier is Build.